The Asana plugin is kept in the `external_plugins/asana` folder of the anthropics/claude-plugins-official GitHub repository. It links Claude Code to Asana's V2 MCP server. Asana itself is a work management platform built around tasks, projects and goals. With the plugin in place, a Claude Code user can create and manage tasks, search projects, update assignments and track progress without leaving the terminal.